Remote Control auto-start in Claude Code changed in version 2.1.222. Repo-local settings, meaning `.claude/settings.json` or `.claude/settings.local.json`, can no longer turn auto-start on. Those two files are still able to turn it off. To enable auto-start, the user sets it at user scope via `/config`.